**Should Skill instructions be strict or loose?**

*A teammate wants every step in our Agent Skills scripted exactly. I'd prefer general guidance everywhere. Who's right?*

Neither, as a blanket rule. How specific an instruction should be depends on how fragile and how variable the task is. This choice is called the degree of freedom, and it has three levels:

- **High freedom:** text-based instructions, for tasks where several approaches are valid, such as code review.
- **Medium freedom:** pseudocode or scripts with parameters, for tasks with a preferred pattern and room for some variation, such as report generation.
- **Low freedom:** specific scripts with few or no parameters, for fragile work such as a database migration.

Assess each task and pick the level that fits. Your teammate's approach suits error-prone operations, and yours suits context-dependent ones.